Nadia, an automation engineer at a publishing house, sees a 403 come back when her script tries to retire an unused project space. Her handler lumps every failure together, so the log line tells her little.

The request she sent is Archive Workspace in the Claude API:

```
POST /v1/organizations/workspaces/{workspace_id}/archive
```

One of the error codes listed for this endpoint is `sandbox_egress_restricted`, and it comes with HTTP status 403. To see whether that is what she received, Nadia reads `error.details.error_code` in the response body and compares it with `sandbox_egress_restricted`. The comparison matters because the endpoint can also return the general HTTP errors that any method can return. She updates the handler to log both the status and the code.